**Glossary: four refusal terms for C# developers on the Claude API**

*Refusal.* A response in which Claude declines to serve the request. The Anthropic C# SDK reports it with `StopReason` equal to `"refusal"`. If the developer has configured nothing else, the request ends at that point.

*Stop details.* The structured `StopDetails` object that accompanies a refusal. It holds a category and an explanation:

```csharp
if (response.StopReason == "refusal" && response.StopDetails is { } details)
{
    Console.WriteLine($"Category: {details.Category?.Raw()}");
    Console.WriteLine($"Explanation: {details.Explanation}");
}
```

The pattern `is { } details` binds the object only when it is present, and `?.Raw()` reads the category value.

*Refusal fallback.* An opt-in mechanism that hands a declined request to another model. C# code can opt in through the server-side `Fallbacks` request parameter, which is beta, or through a `BetaRefusalFallbackHandler` attached to the client.

*Default form.* The server-side variant that the API calls `"default"`. In C# it is `Fallbacks = new Default()` together with `Betas = ["server-side-fallback-2026-07-01"]` on the beta messages call. It works with `claude-fable-5-2`, `claude-fable-5-1`, `claude-opus-5-6`, `claude-opus-5-5`, `claude-opus-5`, `claude-sonnet-5-6` and `claude-sonnet-5-5`, and its documented platforms are limited to the Claude API and Claude Models on Google Cloud (Anthropic managed). The outcome depends on the category of the decline. Where a category has a recommended fallback model, that model serves the request inside the same call. Where it has none, the refusal stands, so a stop-reason check remains necessary with the default form switched on.